**Intellectual property and workforce tasks in Claude for Legal**

Clearing a trademark, triaging freedom to operate (FTO), drafting or triaging a cease-and-desist (C&D), handling a DMCA takedown or counter-notice, checking open-source (OSS) compliance, reviewing IP clauses and tracking a portfolio are covered in Claude for Legal by `ip-legal`. Workforce matters go to another plugin. Tracking leave under FMLA/CFRA/PFL/ADA, classifying workers, running internal investigations, drafting policies with state supplements, and reviewing hires and terminations with jurisdiction-specific flags are what `employment-legal` provides.